A QA engineer has a Claude Console account, but her organization doesn't let developers create API keys. She assumes Claude Code is closed to her and has been asking a colleague to run tasks instead.

Claude Code v2.1.242 or later can sign in to a Console account without creating an API key, even when the organization doesn't let developers create them. She first unsets the key variable:

```bash
unset ANTHROPIC_API_KEY
```

At the `/login` prompt she chooses the Anthropic Console account, then **Sign in with your Console account**. Claude Code stores the OAuth token from the browser sign-in as an Anthropic profile and signs her out of any claude.ai login on the machine.

The option is hidden in some cases, such as when running against a cloud provider or when a settings file sets `forceLoginOrgUUID`. It fails if the organization turned off sign-ins without an API key.